**Decision guide: OPERATIONAL or CONTEXTUAL, and will it be deep-fetched?**

The discover-brand skill in Tribe AI's Brand Voice plugin (anthropics/knowledge-work-plugins on GitHub) weights discovered brand sources by category: AUTHORITATIVE 1.0 as the baseline, OPERATIONAL 0.8, CONVERSATIONAL 0.6, CONTEXTUAL 0.3 and STALE 0.1. These questions sort out a working document that is not an official brand guide.

**Does it show the brand applied in practice?** If it reveals how guidelines manifest in real content, it is OPERATIONAL, at 0.8. Look for templates in active use by teams, sales playbooks containing messaging guidance, email sequences with an established tone, or presentation templates carrying brand messaging. "Enterprise Sales Playbook" is an example.

**Does it only supply background?** Material that informs the brand but does not define it directly is CONTEXTUAL, at 0.3. Competitor analysis documents, industry reports, product documentation and design files without explicit brand guidelines fit, as does a visual-only Figma component library.

**Is it older than 12 months?** If so, an OPERATIONAL or CONTEXTUAL source is left out of deep fetch, the stage where sources are fully retrieved and analyzed. CONVERSATIONAL sources follow the same rule.

**Does its category have anything inside the 12-month window?** When it has none, the single most recent source of that category goes through, flagged as potentially stale.

**Has it been superseded?** A STALE source never enters deep fetch and appears in the discovery report for reference only.

These hard cutoffs exist to stop stale content from polluting discovery, and they operate only in Phase 3, deep fetch. Broad discovery (Phase 1) and triage (Phase 2) still collect every source.